A progress display that shows a gap as missing, instead of having a model fill it with a guess, can only report what exists in files. Here those files are the legacy code and the output that the modernization commands leave in two directories, `analysis/<system>/` and `modernized/<system>/`. Those are the only inputs to the live progress pane that Claude Code's code-modernization plugin draws beside the transcript.